A technical writer at an online chess platform is drafting a runbook entry called "What you will see" for the team's new release helper, and she hasn't run it yet.

The helper is Anthropic's Python tutorial program for async tools in Claude Managed Agents (beta, header `managed-agents-2026-04-01`). It asks an agent on `claude-opus-5-6` to deploy `main` to staging and, while the `deploy` custom tool runs, to draft a release note. The output has two parts. The agent's messages come first, printed as each `agent.message` event arrives:

```python
case "agent.message":
    for block in event.content:
        if block.type == "text":
            print(block.text)
```

Those messages usually include both the release note draft and the outcome of the deploy. A closing line that begins with `Session idle:` follows them, such as `Session idle: end_turn`. Her runbook should say "usually" about the messages and avoid quoting them, because their wording and order vary.